After a client mentions a change in circumstances, an independent adviser wants to see which approaches might fit, put one in place and adjust how it is set up. The Conquest MCP Server, which brings Conquest's financial advice engine into Claude, includes a group of strategy tools named for that kind of work. They are `get_strategy_suggestions`, `get_strategy_annotations`, `apply_strategy`, `set_strategy_enabled` and `update_strategy_settings`. Going by their names, two retrieve suggestions and annotations, while three apply a strategy, set whether it is enabled and update its settings. The plugin's listing says users can explore and apply strategies from Strategic Advice Manager® (SAM), Conquest's AI expert system, and credits SAM with doing the math so that every number stays explainable and auditable.